**Q: `anthropic.content.truncated` = `true`. What got removed?**

It depends on the kind of span. The attribute means that the content of a Full content Claude OpenTelemetry span (one that includes prompts and responses) went over the content limit, 0.75 MB by default, so the Anthropic SDK or the Claude API shortened it.

- On a request span, the system prompt and the earliest messages are dropped first.
- On a tool span, blocks are dropped from the end of the result.

Images and documents are a separate matter: span content shows them only as their type. To keep long text whole, raise or remove the limit, provided your observability platform accepts larger payloads.